Imagine a self-hosted Claude Managed Agents deployment on PostgreSQL (`store.backend: postgres`) where one database role runs `migrate` and a second role runs the servers. The second role needs privileges in the database, and the migrations can hand them out. Put the servers' role, and not the migrating role, in `store.migrate_grant_to`, whose environment variable is `CMA_STORE__MIGRATE_GRANT_TO`. Every migration grants that role what it requires. A Kubernetes deployment is the exception: there the role goes in the chart's `migrate.grantTo` value instead.